**My understanding is that teable-assistant-ops in the Teable plugin works in any Claude setup, shell or no shell. Can someone confirm?**

That's mistaken. `teable-assistant-ops` requires an environment that can run shell commands. It does its work through the `teable` command-line tool (CLI). Where shell access exists, this component of Teable's plugin for Claude operates Teable projects across a wide range of objects: tables, fields, views, records, SQL queries, automations, headless routines and apps. Check that your environment can execute shell commands before relying on it for any of those.